**Active Sessions in the MCP Inspector web client**

Active Sessions lists every session (a connection held open by the backend) across all tabs of the MCP Inspector web client. It opens from the Active sessions button in the header, just left of Client settings. From the list, a session that outlived its tab or whose server crashed can be ended without restarting the Inspector. Each row gives the server and session ID, the transport, the status, the creation time, when a tab was last attached (`now` or `never`), and the number of events queued for a tab to collect.